Tomás has just joined a game studio's platform team and inherits several agents that nobody remembers setting up. He would like to find out who made each one.

Each is a Managed Agents agent on Amazon Bedrock, managed through the `anthropic_beta_bedrock_agent` resource in the Anthropic Terraform provider. That resource has a `created_by` attribute with four nested attributes, named for different kinds of actor: `iam_user_actor`, `person_actor`, `role_actor` and `root_user_actor`. The first holds an IAM user's ARN and unique ID, the second a person's identity provider and subject, the third an IAM role's ARN and unique ID, and the last the root user's ARN.

All four are read-only. Tomás can read them from the resource, but he cannot set them in his configuration.